When a Claude request carries a JSON schema for structured outputs, that schema is cached for as long as 24 hours after it was last used, while neither the prompt nor Claude's output gets stored. Tools marked `strict: true` (strict tool use) share the grammar pipeline and are treated alike. Covered Models are subject to restrictions. Claude Platform labels this zero data retention (ZDR) eligibility as qualified.